**FAQ: omitted values, zero and null in the Claude Agent SDK for TypeScript**

*What happens if I leave out `permissionMode`?*
The answer depends on the version. Release 0.3.286 handed an omitted value to Claude Code. A `defaultMode` from settings then applied, and on third-party providers or with telemetry off the session began in auto mode, as `claude -p` does, unless you passed `permissionMode: 'default'` for manual approvals. Release 0.3.302 switched omission to `default` mode on third-party providers, with telemetry off or on a fresh install; pass `permissionMode: 'auto'` to keep auto mode.

*Does omitting `max_thinking_tokens` reset the thinking budget?*
Not since 0.3.283. A `set_max_thinking_tokens` control request without that field leaves the session's budget as it is. Sending `null` restores the session default.

*What if I change `effortLevel` and leave out `ultracode`?*
As of 0.3.284, an `effortLevel` passed to `applyFlagSettings` that changes the level without `ultracode` turns Ultracode off. Going the other way, this call no longer switches to `xhigh` and keeps the current level:

```ts
applyFlagSettings({ ultracode: true })
```

To check the state, read `applied.ultracodeAvailable` (can this session run Ultracode) and `applied.ultracodeRequested` (is it requested, whether or not it is in effect) from `getSettings()`.

*Does `CLAUDE_CODE_MCP_STARTUP_WAIT_MS=0` remove every first-turn wait for MCP servers?*
No. The variable bounds or disables the wait for connecting servers, but version 0.3.284 kept a wait of up to 2 seconds for servers named in `allowedTools` or by an `mcp_tool` hook, even at `0`.